**Can my pipeline branch on the error text to tell an audience problem from a repository mismatch when Claude federation fails in GitHub Actions?**

No, the text never varies. With Workload Identity Federation (WIF), a workflow trades GitHub's signed identity token for a short-lived Anthropic access token. Every denied exchange gets the same opaque reply: a `401` of type `authentication_error` with the fixed message `Authentication failed`, whichever check rejected it.

The detail lives in the Claude Console. Open the authentication history page at `platform.claude.com/keys/workload-identity?tab=history` and find the entry for the failed attempt. In most cases, though not all, that entry shows the deny reason. A useful pipeline behavior is to print that address when the `401` arrives, so whoever reads the job log knows where to look.